A wedding planner keeps each couple's venue floor plan attached to a note in Evernote. While working with Claude she wants to pull one of those files out, and later she wants to add the revised seating chart so that it is stored with everything else.

Files move in both directions through the Evernote MCP server, which connects an Evernote account to AI tools and appears as the Evernote plugin in the Claude marketplace. Its listing says, "Attached files can be downloaded and new ones uploaded." Two tools in the plugin's list deal with attachments: `get_attachment` and `finalize_attachment`. The floor plan already attached to a note can therefore be downloaded, and the new seating chart can be uploaded, so her files are within reach along with the written text of her notes.